Priya builds booking features for a small travel startup. Her tickets are usually well defined: add a date filter, wire up a new form field. A teammate told her she should "turn up the thinking" in Claude Code before every task, and she wonders where that dial is and whether she needs it.

The dial is called effort. It is the main control in Claude Code for how long Claude thinks, and she changes it by running `/effort` inside the session, followed by a level if she wants one:

```
/effort high
```

For her tickets she can leave it alone. On most plans and providers, a new session runs the default Opus model at `medium` effort, which is plenty for everyday feature work with a clear scope. A date filter with written requirements fits that description.